Sample inputs can sit next to a tool's schema in a Claude API tool definition. Each sample is an object whose keys are the schema's properties, and the samples are collected in a list. A tool taking an employee ID and a quarter gets objects like `{"employee_id": "ENG001", "quarter": "Q3"}`, while a tool taking only a department gets:

```python
"input_examples": [
    {"department": "engineering"},
    {"department": "sales"},
    {"department": "marketing"},
]
```

The field carrying these samples is `input_examples`, used in the Claude Cookbook Python tutorial on Programmatic Tool Calling (November 24, 2025), whose baseline request sets the beta `advanced-tool-use-2025-11-20`.